**How an attempt ends in the latency eval**

Sixteen model calls, the value of `TURN_CAP`, is the limit for one attempt in the Claude Cookbooks latency eval, and each tool result in the final turn before that limit carries `TURN_CAP_MESSAGE`. An answer arrives when a turn calls a recorder, the task-finishing tool; the first such call in that turn is the one taken. Replying with text but no tool call draws `NUDGE_MESSAGE` the first time and closes the attempt unanswered the second time. Refusals and replies truncated at `max_tokens` are additionally marked wrong by the latency notebook. These loop rules come with the `desk_agent` package.